**Q: Which research connectors come with the claude-for-legal law-student plugin, and what does each cover?**

The legal research connectors in Anthropic's law-student plugin include CourtListener and Descrybe. CourtListener covers U.S. court opinions, PACER dockets and citation verification. Descrybe covers primary-law search, citation treatment and quoted-language verification.

A citation retrieved through either connector is tagged with its source and can be traced back. The plugin's README describes the connectors as more than data sources, calling them "the difference between a verified citation and a citation you have to check."